# Comparing the Three Drawing Methods of Zoom's Immersive Mode

The Zoom Apps SDK Layers API fills an immersive layout with three kinds of element: participant video, images and the app's own webview. Each has a draw method and a matching clear method, as described in the immersive-mode guide of the Zoom plugin in Anthropic's knowledge-work-plugins repository.

| Element | Draw | Clear |
|---|---|---|
| Participant video | `drawParticipant` | `clearParticipant({ participantUUID })` |
| Background, overlay or border | `drawImage` | `clearImage({ imageId })` |
| Interactive web overlay | `drawWebView` | `clearWebView()` |

For `drawParticipant`, position and size are PixelValues, which may be `"Npx"`, `"N%"` or a number. Width and height keep the aspect ratio, and `zIndex` determines stacking, with higher values on top.

Images differ in their input. The `drawImage` method takes a JavaScript `ImageData` object, obtained by drawing on a canvas and calling `ctx.getImageData()`, and base64 is not the format it uses. Its response contains an `imageId`, which the app should save.

The webview differs in its limit. A rendering context, the session opened by `runRenderingContext`, allows only one. It is placed with `x`, `y`, `width`, `height` and `zIndex`:

```javascript
await zoomSdk.drawWebView({
  x: 400, y: 600,
  width: 480, height: 100,
  zIndex: 2
});
```

Removal shows the same differences. A participant is cleared by UUID, an image by the ID from the `drawImage` response, and the webview with no argument at all, per TypeDoc v0.16.36:

```javascript
await zoomSdk.clearParticipant({ participantUUID: 'uuid' });
await zoomSdk.clearImage({ imageId: 'id-from-drawImage-response' });
await zoomSdk.clearWebView();
```